The profile-creating organization, meaning the Anthropic organization that creates your user profiles, is the one to link a cloud account from when your aim is to send user profile IDs. A link made for a program comes from the organization that has the program or is applying for it. When you need both and they involve two organizations, your account team tells you which to use in the Verification Portal, so ask first.